**Q: I'm starting an Android app that embeds Zoom meetings. Does the Zoom plugin for Claude suggest how to structure it?**

Yes. The partner-built Zoom plugin in Anthropic's knowledge-work-plugins GitHub repository includes an Android architecture guide for the Zoom Meeting SDK, and that guide describes a model with four layers:

1. An app UI layer.
2. A meeting orchestration layer.
3. An SDK facade layer.
4. A backend signing service.

The UI layer wraps the screens, the orchestration layer is a state machine for init, auth, join and start, the facade layer holds the SDK's interfaces and controllers, and the signing service issues short-lived signatures or JWTs. The Zoom plugin itself is a Claude plugin for planning, building and debugging Zoom integrations.